**Question:** I read that a "primary owner" has to enable Anthropic's Compliance API. Our company only uses Claude Console and isn't linked under any parent organization. Are we stuck?

**Answer:** The primary-owner rule belongs to Claude Enterprise. An organization with no parent is called a standalone Claude Console organization, and there the Compliance API is enabled by an organization admin, provided the organization is eligible. Ask one of your admins, or do it yourself if you hold that role. The eligibility condition matters, because this path is described only for eligible standalone organizations. Organizations in other situations, such as those with Enterprise Frontier Safeguards, should follow the "Set up the Compliance API" guide.